**Can I take whatever `iss` a Claude Managed Agents grant contains, pull its keys, verify the signature, and look up the customer afterwards?**

Reverse that order. For a workload authorization grant (beta, available by request), first confirm that `iss` matches a customer issuer you stored, meaning the Anthropic URL that identifies the organization running the agents. Only after that match should your authorization server fetch signing keys:

1. Read `/.well-known/openid-configuration` under the issuer URL.
2. Check that the document's `issuer` value equals that URL.
3. Fetch the keys from the address in its `jwks_uri`.

Then verify the grant's signature with the key that the header's `kid` identifies.